Olga rebuilt her Model Context Protocol (MCP) server at the last minute, replaced the file on its GitHub release, and forgot to update the checksum in her listing. She is tempted to leave it, reasoning that the registry would be the one to object if the number mattered.

That reasoning fails for MCPB packages, the prebuilt artifacts distributed through GitHub or GitLab releases. The MCP Registry (currently in preview) requires a `fileSha256` property in `server.json` but does not validate the hash. MCP clients do validate it before installation, to ensure file integrity, and downstream registries may implement their own validation as well. The registry's silence says nothing about whether Olga's hash is right.

She should compute the hash from the exact file that users will download and use that value for `fileSha256`:

```bash
openssl dgst -sha256 image-processor.mcpb
```